**Q: We have a private VPC endpoint for Bedrock, so I plan to point Claude Desktop's identity provider sign-in straight at it with no proxy. That should accept Entra ID tokens, right?**

It won't. Amazon Bedrock endpoints reject identity-provider tokens, and that includes VPC endpoints. With identity provider sign-in in Claude Desktop on 3P (third-party inference), `inferenceBedrockBaseUrl` is required and must point to your organization's proxy. The proxy validates the user's token and calls Amazon Bedrock with its own AWS credentials.

Without a proxy, use in-app AWS sign-in instead. Users then sign in through IAM Identity Center inside the app, and you can configure Microsoft Entra ID as the identity source for Identity Center so that they keep their corporate credentials.